`system` and `tools` should be pinned per conversation when a harness relies on Claude's preserved thinking. Store the values sent in each conversation's last successful request and keep resending them; give updated versions to new conversations only. Rolling back to an older version is no safe alternative, since the newest thinking blocks were produced after the latest version and become invalid. Two kinds of change do reach running conversations: a tool removed or an instruction changed for safety, and the deletion of a secret, injected text or personal data that must go.